The head of hardware at a wearables company has a stack of patents and wants to see, piece by piece, which ones his on-device speech recognizer might touch. The core of the fto-triage skill, in the ip-legal plugin of Anthropic's claude-for-legal repository, is a claim-chart first pass. Claude picks the patents with the most plausible read on the product, usually the 2–5 with the closest technical mapping, and writes one chart per independent claim:

```
| Claim element | Does the product practice this? | Basis |
|---|---|---|
| "A [preamble phrase]" | [yes / no / possibly / depends on construction] | [one sentence — what in the product maps; what doesn't; what's ambiguous] |
| "comprising [element 1]" | [yes / no / possibly] | [mapping or gap] |
| "wherein [element 2]" | [yes / no / possibly] | [mapping or gap] |
| [continue for every element] | | |
```

The chart starts with the preamble, the claim's opening phrase, and covers every element. It feeds patent counsel's review and is not a freedom-to-operate opinion.